Tool use, the feature that lets Claude request outside information, handles a current-weather question in a fixed sequence. The developer includes details in the prompt about how to retrieve weather data. Claude recognizes that it needs current information and requests weather data for the specific location. The server calls a weather API for real-time conditions and sends that data to Claude, which combines it with the user's question to provide an accurate, current response.